Searching the Compliance API activity feed for downloads of organization-owned plugins turns up nothing, because those downloads are not recorded. This differs from plugins in members' personal marketplaces, whose downloads may appear as `claude_plugin_archive_accessed` events, without a guarantee. Both behaviors belong to `GET /v1/organizations/plugins/{plugin_id}/versions/{version}/content`, the Download Plugin Version Archive endpoint of Anthropic's Plugins API, which is offered to Claude Enterprise organizations only.